Feedback on a live artifact (an interactive page saved on the device) can reach Claude from two places in Claude Desktop on third-party (3P). From the artifact's own page, supported since version 20.10192.0, the app opens the chat or task that receives the remark, or begins a new task when the receiving task has been archived or deleted. With the artifact open next to its chat or task, supported since version 20.3155.0, the text lands in the message box for Claude after the user clicks **Comment**.